# How Managed Agents support grew in the `ant` CLI, May to July 2026

Managed Agents, also abbreviated CMA, gained coverage in Anthropic's `ant` CLI through a series of releases. Four of them are told here in order.

**6 May 2026, version 1.7.0.** This release added API support for multiagents and outcomes in Managed Agents. Webhooks and vault validation came with it.

**19 May 2026, version 1.9.0.** The client gained support for self-hosted sandboxes in Managed Agents, delivered with sandbox helpers.

**30 June 2026, version 1.14.0.** Five additions shipped together: event delta streaming, agent overrides, reverse pagination, vault credential injection scoping, and webhook events for agents and for deployments.

**22 July 2026, version 1.19.0.** Support arrived for model effort, initial session events and threads delta streaming.

Three themes appear twice in this sequence, each time under a different name, and the versions should be kept apart:

- *Streaming.* Event delta streaming dates from 1.14.0. Threads delta streaming followed about three weeks later in 1.19.0.
- *Webhooks.* Webhooks first appeared in 1.7.0. The agent and deployment webhook events were a later addition, in 1.14.0.
- *Vaults.* Vault validation belongs to 1.7.0, and vault credential injection scoping belongs to 1.14.0.

As an example, a copy of `ant` at 1.9.0 was released after multiagents, outcomes and self-hosted sandboxes had been added, but before agent overrides (1.14.0) and model effort (1.19.0).